**Q: Anthropic's sample compaction prompt for computer use has a lot of headings. Why does each one exist?**

Each part of `COMPACT_PROMPT`, the example prompt for summarizing an agent's history in Anthropic's May 13, 2026 computer and browser use guide, targets a specific failure mode. User Instructions prevents task drift. Task Template lets the agent keep iterating without re-deriving the workflow, and Constraints and Rules stops it from violating rules it already knew. Actions Taken tracks past progress. Errors and Fixes prevents retries of failed approaches, as in Anthropic's example: "I already tried clicking Submit; it doesn't work until the Terms checkbox is checked". Progress Tracking prevents restarts and skipped items. Current State and Next Step together give an unambiguous point to resume.